A pipeline that sends Claude a few batched requests, goes quiet for a quarter of an hour and then sends a few more is working against its own prompt cache. Keeping requests flowing steadily makes hits more likely, although hits in the Message Batches API are always best-effort. The reason that pauses matter is expiry: prompt cache entries have a 5-minute lifetime.